**Someone on my team says Claude Sonnet 5 gets switched off on June 30, 2027, so we have a hard deadline. Accurate?**

That date is a floor and not a scheduled shutdown. The commitment is that Claude Sonnet 5 retires not sooner than June 30, 2027, one year after its release on June 30, 2026.

Its status is Active (legacy). The model remains available, so `claude-sonnet-5` can still be called, but it is no longer the current Sonnet model. That role belongs to Claude Sonnet 5.6, and developers on Claude Sonnet 5 should consider migrating to it. For planning, count on availability until June 30, 2027, and treat the time after that as not promised by this commitment.